**How many commands is the Compose swap?**

*Self-hosted Claude Managed Agents, backup loaded, only `postgres` running. Want copy-paste.*

Two, both run from the old Compose directory in the terminal you set up for the restore. This one moves the current database to an `_upgraded` name and gives the `_restored` copy the original name:

```bash
docker compose exec -T postgres sh -c 'psql -U "$POSTGRES_USER" -d postgres \
    -c "ALTER DATABASE $POSTGRES_DB RENAME TO ${POSTGRES_DB}_upgraded" \
    -c "ALTER DATABASE ${POSTGRES_DB}_restored RENAME TO $POSTGRES_DB"'
```

The second rebuilds the statistics that PostgreSQL uses to plan queries:

```bash
docker compose exec -T postgres sh -c 'psql -U "$POSTGRES_USER" -d "$POSTGRES_DB" -c ANALYZE'
```

Type `$POSTGRES_USER` and `$POSTGRES_DB` literally, since the container sets them. Your previous database remains on disk after the rename.